Deny Connector Request is a beta Organization endpoint of the Claude API that denies the organization's Connector Request for one directory connector. Every member waiting on the request is denied. When the call is made with `block`, the connector is blocked as well, which means members can no longer ask for it.

```
POST /v1/organizations/connector_requests/{directory_connector_id}/deny
```